An engineer who says "I tried it once and it hallucinated" most likely gave Claude Code too little context. Pointing at the files that matter with @-mentions, pasting the real error output, and creating a `CLAUDE.md` file typically fix the result. The command for that last step is:

```
/init
```

A colleague can show the effect by repeating the engineer's first prompt with the right files @-mentioned. The Claude Code champion kit describes such cases as usually a context problem, not a model problem.